**A summary cannot reveal a missing case**

"Thirty inputs covering refunds, shipping and account issues" sounds complete, yet it gives the owner of a Claude-powered support app little to judge. Reading the inputs shows whether they resemble real traffic, whether an obvious scenario was left out, and whether some cases test things nobody cares about. Those three judgments, made on the cases themselves, are what approving an eval's input set consists of.